A skeptical architect on a patent-search product hears that editing a system prompt mid-conversation costs about 25 to 50 times more than sending the text in a message. Before quoting that to her team, she wants to know whether the test resembles their workload.

Anthropic ran the comparison on the Messages API with three models: Claude Fable 5.1, Claude Opus 5.5 and Claude Sonnet 5.5. The starting point was a cached conversation of about 100,000 tokens that held the model's first reply together with its thinking. Each change was sent both ways, in a form that breaks the prompt cache and in a form that keeps it. A system prompt edit was set against a mid-conversation system message, and a top-level effort change against per-message effort (beta), where the gap was 20 to 40 times.

She can compare her product's model, API and conversation length against those conditions.